**What is Phoenix by HG Insights? I saw the name next to Claude somewhere.**

Phoenix by HG Insights is a plugin listed in the Claude marketplace on claude.com. Its listing carries the one-line description "AI-powered B2B data intelligence & analytics," where B2B means business-to-business. The listing says that the plugin gives Claude access to data about companies, including the technologies they use, their spending patterns and their firmographic profiles, and it names sales, marketing and strategy teams as the people it helps. The marketplace page has an "Add to Claude" button and lists the 15 tools that Phoenix provides.